**I searched CloudTrail for the `request-id` value from a Claude Platform on AWS response. Wrong header?**

Yes. CloudTrail indexes the other one, `x-amzn-requestid`. Every Claude Platform on AWS response includes both headers, and each has its own audience.

`x-amzn-requestid` holds the AWS request ID. It is the primary ID, and it's the value to use in AWS tooling or in a case with AWS support.

`request-id` holds the Anthropic request ID. It is the secondary ID, meant for conversations with Anthropic support.

If the call you're tracing was an inference request, remember that CloudTrail classes it as a Data event, which is recorded only when data event logging has been configured.